Managers practiced delivering feedback to a defensive direct report in immersive coaching simulations that one Hume AI customer ran on EVI, Hume's voice-to-voice platform. Alan Cowen, Hume's founder, said the customer found that the model "adapts to complex personality traits throughout a long conversation." The model was Claude 3.5 Sonnet, which Cowen, quoted in Anthropic's case study, said users love and consider a good personality fit for EVI.